The `content` object of a Zoom Chatbot API message has two parts in the example given by the Zoom plugin's Team Chat skill. Its `head` holds a `text` and a `sub_head` with its own `text`. Its `body` is an array of typed components: `message` for plain text, `fields` for key-value pairs, and `actions` for buttons.

```javascript
content: {
  head: {
    text: 'Build Notification',
    sub_head: { text: 'CI/CD Pipeline' }
  },
  body: [
    { type: 'message', text: 'Deployment successful!' },
    {
      type: 'fields',
      items: [
        { key: 'Branch', value: 'main' },
        { key: 'Commit', value: 'abc123' }
      ]
    },
    {
      type: 'actions',
      items: [
        { text: 'View Logs', value: 'view_logs', style: 'Primary' },
        { text: 'Dismiss', value: 'dismiss', style: 'Default' }
      ]
    }
  ]
}
```